**Q: We already build our own Google auth client elsewhere in the codebase because we impersonate a service account. Can Anthropic's Vertex library for TypeScript just take that object?**

Yes. For advanced use cases such as service account impersonation, the `AnthropicVertex` client in `@anthropic-ai/vertex-sdk` (the TypeScript/JavaScript library for reaching Claude via Google Vertex AI) accepts a pre-configured `AuthClient`. Hand it over through the `authClient` option:

```js
import { AnthropicVertex } from '@anthropic-ai/vertex-sdk';

// authClient is the AuthClient you have already configured
const client = new AnthropicVertex({
  authClient,
  region: 'global',
  projectId: 'my-project-id',
});
```

Don't confuse it with the `googleAuth` option, which takes a `GoogleAuth` instance from `google-auth-library`. An `AuthClient` that is already set up, such as an impersonated credential, belongs in `authClient`.